Opus 4.5 accepts `temperature`, `top_p` and `top_k` on Claude API version `2023-06-01` until it retires on 2027-01-22. It shares that support with Opus 4.6, Sonnet 4.6 and Haiku 4.5, the rest of the Claude 4.6 / 4.5 line. On Amazon Bedrock and Google Cloud Vertex AI, older models that each platform still serves also accept these sampling parameters, and those platforms set their own retirement schedules. API version `2026-10-21` rejects the three parameters on all models.